# Two coordinate spaces in Claude computer use

An application that implements Claude's computer use tool works with two grids of pixels. One belongs to the real display. The other belongs to the screenshot returned to Claude, and Claude expresses its coordinates in that second grid.

The grids often differ. With `computer_toolset_20260801`, a screenshot or zoom image that exceeds the model's image limits is rejected, not shrunk by the API, so the application resizes large captures itself. It then has to convert coordinates in the other direction, multiplying each by screen size over screenshot size. For a 3840x2160 display reduced to 1280x720 the ratio is 3, and a click at `[400, 250]` belongs at (1200, 750). Skipping the conversion produces clicks that are consistently off in one direction. On macOS Retina displays, the 2x device pixel ratio has to be included as well.

Resizing has a second cost. Detail lost in reducing a 4K or larger source, a distorted aspect ratio, or a very small target can leave a click in the right area yet off the control. Preserving the aspect ratio helps, as does capturing at lower DPI or cropping to the relevant region. An enabled and implemented `zoom` member lets Claude inspect a region at full resolution. When accuracy is poor everywhere, the resolution is probably too low, and 1280x720 is a baseline to try.

The application should also confirm that an action is safe and valid before running it. This Python check refuses a click outside the display:

```python
display_width, display_height = 1024, 768


def validate_action(action_type, params):
    if action_type == "left_click" and "coordinate" in params:
        x, y = params["coordinate"]
        if not (0 <= x < display_width and 0 <= y < display_height):
            return False, "Coordinates out of bounds"
    return True, None
```